Whether a company writes "RESOLVED, THAT" or "BE IT RESOLVED" is one of the details Claude reads from uploaded past minutes when setting up Anthropic's corporate-legal plugin (claude-for-legal repository). Others include the order of sections, the header (company name, meeting type, date, location), how attendance is recorded, whether discussion is captured as long-form narrative, action minutes or a hybrid, how exhibits are referenced, the signature block, and recurring recitals. The cold-start-interview skill has Claude save all of this under `## Board & Secretary` as a block named `**Minutes template:**`.